**"Introduction to subagents" on Claude Academy**

"Introduction to subagents" is a Claude Academy course made up of 4 lessons, with a length of 45 minutes. It offers no completion badge. Its subject is delegating tasks to Claude Code subagents, the isolated assistants that work in their own context windows and return focused summaries to the main conversation.